`/workspace` files of a session on a self-hosted Claude Managed Agents server can be saved in either of two ways. One is to copy them out of the session's container or pod while it is running. The other is to mount the session's volume read-only and copy from the mount. Whichever route is chosen, the copying tool must be one that doesn't follow symbolic links, and `tar` is such a tool.